**A prefix failure after a switch has another cause**

When a Claude API conversation with preserved `thinking` blocks fails the prefix check (the test for changes to the conversation before a block) right after moving to a different model, the move alone does not explain it. Switching models is not treated as editing history, so something else in the conversation changed. The reason is that a thinking `signature` covers a conversation record, and that record does not include the request's `model` field.